**Am I right that Legal Brain Agent covers more than legislation? I need court decisions and books too.**

That's right. Legal Brain Agent, the plugin that Bengo4.com developed and that is listed on the Claude marketplace, cross-searches several kinds of information source, meaning that it searches across them together. Its listing names statutes, case law, books and guidelines (法令・判例・書籍・ガイドライン), so court decisions and books are both included. Beyond retrieval, the listing presents it as an AI agent specialized in legal work that carries out complex research and tasks autonomously. Using it from Claude requires a paid LegalBrain エージェント contract.